The containers of a fishing-charter booking system have `AWS_REGION` set for the company's other AWS services, but Claude calls should go to `us-west-2`. Changing the variable would disturb everything else in the container.

It can stay untouched. The SDK client for Claude Platform on AWS (in beta) reads `AWS_REGION` only if no region was set at creation, so an explicit region overrides it. In Python:

```python
from anthropic import AnthropicAWS

client = AnthropicAWS(aws_region="us-west-2")
```

The same setting is `awsRegion` in TypeScript and PHP, `AWSRegion` in Go, `.region()` in Java and Rust, and `AwsClientOptions.AwsRegion` in C#. The client uses the region to sign requests with SigV4 and to build the base URL. There is no default region, so a client that needs one and can't find it fails with an error.